One to two paragraphs, grounded in evidence and possibly built as a claim with two pieces of evidence, is what grades 6–8 write to close a social studies lesson. Grades 9–12 instead make a claim, cite evidence, give reasoning and acknowledge complexity, at a length that fits the minutes left. Both tasks are exit tickets as specified in the social studies reference file of Anthropic's `k12-lesson-plan-creation` skill, from the GitHub repository anthropics/k12-teacher-skills.